Divya Mehta, Product Manager at Hebbia, said that basic AI chat applications fail to handle 84% of real-world queries. In Anthropic's case study of Hebbia, an AI platform for knowledge work that uses Claude, she gave the reason: "These questions required analyzing vast amounts of data across multiple documents. Simple retrieval of relevant text wasn't enough—users needed comprehensive analysis to generate meaningful insights."